**`allowedEgressHosts` and the telemetry export**

`allowedEgressHosts` is the agent egress allowlist in Claude Desktop on third-party (3P), and the OpenTelemetry export isn't checked against it. The collector address configured in `otlpEndpoint` therefore doesn't need an entry in that list. A network step is still required elsewhere: the collector's host must be allowed on the organization's perimeter firewall.